The DevExpress Blazor Components plugin carries the Verified developer tier in the Claude marketplace. The marketplace defines the tier in one sentence: "Verified plugins come from developers whose identity Anthropic has verified." The label on this plugin, which bundles DevExpress Blazor skills, therefore states that Anthropic has verified the identity of the developer behind it.